**Q: What steps actually get an MCP working group to back my proposal?**

For a Model Context Protocol (MCP) Specification Enhancement Proposal (SEP), the route to working group sponsorship runs like this:

1. Check whether the idea fits the roadmap's current focus, since SEPs outside its priority areas face a longer queue and a higher bar.
2. Take the idea to the working group that covers the area, in its Discord channel or at a meeting.
3. Reach consensus there, then draft a SEP the group wants to sponsor. Read the design principles, try the idea as an extension first where its shape allows, and build a prototype that satisfies the Prototype Requirements.

From that point the working group brings the SEP to the Core Maintainers for review.